# Pairing session: the delete call that didn't finish

Two developers on Claude Platform are ending Anthropic's use of a draining Amazon S3 bucket, formerly customer-owned storage for Enterprise Frontier Safeguards (EFS, in beta). They use the Python SDK to delete its External Storage, Anthropic's record of the bucket, listed in the Claude Console as a storage destination.

```python
client = anthropic.Anthropic()

deleted = client.beta.organization.external_storage.delete(
    "estrg_01SDCCSbTxrXDpWc1phhtcfK"
)

print(f"id: {deleted.id}")
```

**The call returns a 400 with `external_storage_in_use`.** For a `draining` bucket, the first call does that, since this delete takes more than one call. They get the External Storage and read `status.removal_started`. If it's `false`, the error message says what to do. If it's `true`, removal is irreversible, and they resend the delete every few minutes.

**"Are we even eligible?"** On Claude Platform, only if Anthropic's records show that the organization uses Claude solely for internal tools. On Claude Platform on AWS, a storage destination that a workspace has used can't be deleted.

**"Would the Console be one click?"** Not necessarily. **Delete** sits in the row's menu under **Storage destinations** on the Data retention page, and the Console explains any refusal. A row that lingers for a few minutes needs **Finish deleting**, and one that lingers past an hour goes to the Anthropic account team. Removing Anthropic's access, and then deleting the bucket, come after the row has gone.

**"Once it succeeds, is the data gone?"** No. The bucket is untouched, and whoever has access to it and its key can read any Transcripts, Safety Cases, and team responses still inside. Reusing it for customer-owned storage requires emptying it first, down to earlier file versions.